**Four measurement routes for a Claude API latency test**

The measurement route is the way one latency change on a Claude API workload gets observed, and four are available. The whole eval (the project's own quality test) covers anything that alters what the model sees or writes across a task. One request shape covers prompt caching, a shorter prompt or a per-call setting. Logs cover changes to the shape of traffic, and a count on recorded runs covers a limit. Of the routes able to detect the change, the cheapest is the one to use.